Organization-level management on Claude Platform covers two kinds of object: the workspaces themselves and the organization's members. Both are handled through the Admin API, whose endpoints let code create a workspace, list workspaces, archive one, and add, update or remove workspace members. These endpoints require Admin API credentials. A key whose scope is a single workspace won't work with them, and that includes a workspace key.